`source.type` separates overridden from inherited limits inside one workspace entry when Claude's Rate Limits API (Admin API) is called with `include_inherited=true`. The value `workspace` marks a stored override. The value `organization` marks an inherited limit, whose `value` equals `org_limit`, the organization-level figure. Both kinds can share a `limits` array:

```json
[
  {
    "type": "requests_per_minute",
    "value": 1000,
    "org_limit": 4000,
    "source": { "type": "workspace" }
  },
  {
    "type": "output_tokens_per_minute",
    "value": 800000,
    "org_limit": 800000,
    "source": { "type": "organization" }
  }
]
```